**Q: My understanding is that ppt-template-creator's content slide example finds the title one way and the body another, and puts more than one header in the same text frame. Have I got that right?**

Yes. In the ppt-template-creator skill (anthropics/financial-services repository), the SKILL.md template's content slide example identifies the title by placeholder type, `ph_type == 1`, and the body by placeholder `idx`, written as the blank `[BODY_IDX]`. One text frame then receives two level-0 headers mixed with level-1 bullets. The wording and figures are sample text only. The opening of the python-pptx example reads:

```python
slide = prs.slides.add_slide(prs.slide_layouts[[CONTENT_IDX]])
for shape in slide.shapes:
    if hasattr(shape, 'placeholder_format'):
        ph_type = shape.placeholder_format.type
        idx = shape.placeholder_format.idx
        if ph_type == 1:
            shape.text = "Executive Summary"
        elif idx == [BODY_IDX]:
            tf = shape.text_frame
            for para in tf.paragraphs:
                para.clear()
            content = [
                ("Key Findings", 0),
                ("Revenue grew 40% YoY to $50M", 1),
                ("Expanded to 3 new markets", 1),
                ("Recommendation", 0),
                ("Proceed with strategic initiative", 1),
            ]
```